**Our tier isn't changing, so do our token limits stay put?**

*I figured limits belong to the tier, not the model. We'll be on the same tier after swapping `claude-opus-5` for `claude-fable-5-2`, so I left capacity off the launch checklist.*

Put it back on. Staying on the same tier doesn't give you the same numbers, because Claude Fable 5.2's token limits are lower than Claude Opus 5's at each tier. The two models also don't draw on a common limit: Claude Fable 5.2 has a rate limit of its own, separate from the one your Claude Opus 5 traffic uses. Look up your Claude Fable 5.2 rate limits and compare them with your production token volume before you move that traffic.